# How to start administering Claude for Government after leaving the web app

These steps are for the first administrator at an agency that is moving from Claude for Government Web, the retired web app, to Claude Desktop connected to Claude for Government.

**1. Open the admin portal in a browser.** Type your agency's Claude for Government address and add `/gateway` to the end. The admin portal isn't part of the Claude Desktop app, so there is no point in looking for it there.

**2. Sign in without single sign-on.** At this stage single sign-on isn't connected yet. The sign-in page at that same `/gateway` address can email you a sign-in link, and the link works only once.

**3. Begin with the setup wizard.** Roles and administrative settings from Claude for Government Web aren't copied over. Your agency's administrators configure the admin portal themselves, and the setup wizard is the starting point. Plan to assign roles and choose settings again, because the web app's configuration won't be waiting for you.

**4. Remind users about their own data.** Users copy their conversations and projects into Claude Desktop with the Claude for Government Web import, which each person runs individually. To prompt them, go to the **Config** page and turn on the switch named **Show the Claude for Government Web import banner**.

Questions that depend on your agency's agreement go to your Anthropic representative.